When choosing an iteration cap for an agent that uses Claude's server-side tools, such as web search, leave room for paused turns. In the beta tool runner of the Python and TypeScript SDKs, which drives the tool-use loop automatically, a response with `stop_reason: "pause_turn"` is resumed without any code from you, and each such resume uses up one count of `max_iterations`. This behavior depends on the SDK version: it starts with `anthropic` 1.1.0 for Python and `@anthropic-ai/sdk` 0.121.0 for TypeScript, and older releases stop at the pause.